Mei Lin builds static sites and has a Claude Code slash command that generates a batch of files. When it failed halfway last week, her folder held a mix of old and new pages, and she had to sort them out by hand.

An atomic operation, one that either fully succeeds or fully fails, is the reliability pattern for this in the marketplace-considerations reference of the plugin-dev plugin's command-development skill. All changes happen first in a temporary workspace created with `mktemp -d`. If `$?` equals 0, the files move into `./target/`. Otherwise the workspace is deleted, so no changes are applied and it is safe to retry.

```markdown
TEMP_DIR=$(mktemp -d)

Performing changes in isolated environment...
[Make changes in $TEMP_DIR]

if [ $? -eq 0 ]; then
  ✓ Changes validated

  Applying changes atomically...
  mv $TEMP_DIR/* ./target/

  ✓ Operation complete
else
  ❌ Changes failed validation

  Rolling back...
  rm -rf $TEMP_DIR

  No changes applied. Safe to retry.
fi
```